The settings screen of a language-tutoring app for schools has a plain gray link that reads "Connect your AI account." Its front-end developer chose the wording herself and was about to redraw a logo by hand, so that a school could start paying for its own Claude usage.

She doesn't need to design this control. Linked billing, a beta feature of Claude Platform OAuth that lets an app bill Claude API requests to a customer's own Claude organization, has a ready-made "Link your Claude organization" button. Anthropic publishes its HTML, CSS, colors, and logo at https://platform.claude.com/docs/en/manage-claude/oauth-apps/buttons#linked-billing, and she can take all four from there.

The approval itself happens on Anthropic's page at `auth.claude.com`, not in her app, and the approver needs the Admin or Billing role in the organization being linked. Claude Platform OAuth is prerelease software: endpoints, parameters, and behavior can change, and it might not be suitable for production use.